A content-moderation service for a forum sends a very large number of tiny requests to Claude in Amazon Bedrock. Token volume stays modest, yet the team is bumping into a cap on how many calls it can make each minute, and a developer drafts an email to Anthropic.

The email has the wrong recipient. Requests-per-minute (RPM) limits are enforced by AWS on the Bedrock side, and AWS Support handles RPM adjustments.

Token quotas are a separate limit, measured in tokens per minute (TPM). The default is 2 million input TPM. A customer can request as much as 5 million input TPM and 500,000 output TPM with no additional Anthropic approval. Since the forum's trouble is call count, a TPM increase is the wrong request, and the team should ask AWS Support about RPM.